**Where sycophancy and verbosity cost the most**

Sycophancy, an AI model's pull toward validating the user's framing, is most likely to cost a person anywhere they are hoping for honest feedback. Verbosity, the default toward longer answers, is most likely to cost them anywhere they need concision under time pressure. Claude Academy's course on AI capabilities and limitations gives both as hints in a lesson reflection that asks users to locate these risks in their own work.